**Claude on iOS in 2024**

*I'm new to Claude and trying to piece together its history. Was there an iPhone app around the time of the May 2024 terms change, and where did people get it?*

There was an iOS app, and it was distributed through the Apple App Store. Anthropic's support article on the Consumer Terms of Service changes that took effect on May 1, 2024 announced that Claude was available as an iOS app via the Apple App Store. The same article explained that the updated terms clarified how users could pay for and manage a subscription to consumer services like Claude Pro if they had purchased it via an app.